While cleaning up an internal wiki, Carlos finds an old screenshot of his team's model list with costs beside each name. The team uses Claude Platform on AWS, and he wants to know whether those figures can be trusted.

Before Claude Code v2.1.206, Claude Platform on AWS sessions and gateway sessions showed Anthropic list prices in the `/model` picker. In those versions a row could also show the price of a different model than the one it selected, so a screenshot from that period is a poor reference.

Today the picker shows prices when Claude Code talks to the Anthropic API, directly or through an LLM gateway that proxies it, and each price belongs to the model its row selects. On third-party providers and the Claude apps gateway, rows show no price. The price is only a display label and doesn't affect what a provider bills.